Extended batch output, the feature tied to the `output-300k-2026-03-24` beta header, isn't available on Claude Sonnet 5.6. Sending the header leaves the model's output limit unchanged. Each batch request must keep `max_tokens` (Java and PHP: `maxTokens`; C# and Go: `MaxTokens`) at 128,000 or less, and longer output has to be split across requests. Going over doesn't block the batch from being created, but every request above the limit receives an `errored` result. This affects migrations from Claude Sonnet 5.5, Claude Sonnet 5, Claude Sonnet 4.6 and Claude Haiku 5.5.